Runners email a race organizer to register, each in their own style. The developer needs name, distance and shirt size for a spreadsheet, and Claude's replies contain all three, but inside friendly sentences that are laid out differently every time.

Tool use on the Claude API is a way to get structured, guaranteed-shape output. When an application needs a JSON object with specific fields, and not prose that happens to include the information, a tool schema enforces the shape. The developer defines a registration tool whose schema declares the three fields and passes it in the `tools` array along with the email text. When Claude calls that tool, the response contains a `tool_use` block with the tool name and a JSON object of arguments. The code extracts those arguments, adds the spreadsheet row, and sends the outcome back in a `tool_result` block.